**Is there a way to design custom merch without leaving Claude? A friend mentioned something called Fourthwall.**

Yes. Fourthwall is a plugin listed in the Claude marketplace, where its tagline reads "Make custom merch & streetwear." Its purpose is to let you make custom apparel, merch and streetwear with Fourthwall directly inside Claude, so the design work happens in the chat itself. The marketplace page for the Fourthwall plugin carries an "Add to Claude" button. Merch here means physical products carrying your own design, and Fourthwall's listing describes starting from a logo or image that you supply.